**Design note: per-tool config types in the Managed Agents SDKs**

Claude Managed Agents lets an agent adjust one built-in tool at a time through the `configs` array of `agent_toolset_20260401`. As JSON, an entry looks like `{ "name": "...", "type": "...", "enabled": bool, "permission_policy": {...} }`, with `name` selecting the tool. Entries are not all alike: those for `web_search` and `web_fetch` accept web settings as well. The `permission_policy` value (`always_allow`, `always_ask` or `auto`) determines whether calls run automatically, wait for approval or are evaluated by the server. Those policies also apply to MCP toolsets and to custom tools, where your application, as executor, acts on the outcome.

Typed SDKs model an entry as a union with eight members, one for each built-in tool, using `type` as the discriminator. `BetaManagedAgentsBashToolConfigParams` describes `bash`, `BetaManagedAgentsWebSearchToolConfigParams` describes `web_search`, and `BetaManagedAgentsWebFetchToolConfigParams` describes `web_fetch`.

Each of four languages has its own way to construct a `web_fetch` entry, with `...` marking settings to supply:

| SDK | Construction |
|---|---|
| PHP | `BetaManagedAgentsWebFetchToolConfigParams::with(enabled: false)` |
| C# | `new BetaManagedAgentsWebFetchToolConfigParams { Enabled = false }` |
| Java | `.addConfig(BetaManagedAgentsWebFetchToolConfigParams.builder()...build())` |
| Go | `BetaManagedAgentsAgentToolConfigParamsUnion{OfWebFetch: &anthropic.BetaManagedAgentsWebFetchToolConfigParams{...}}` |

In Go, the union type `BetaManagedAgentsAgentToolConfigParamsUnion` has an arm per tool. `OfWebFetch` and `OfWebSearch` cover the web tools, `OfBash` covers the shell, `OfRead`, `OfWrite` and `OfEdit` cover file operations, and `OfGlob` and `OfGrep` cover file pattern matching and text search.